`subtype` is the string field on `ResultMessage`, the final result message of the Python Agent SDK, that determines which of the message's other fields are populated. It takes one of five values:

- `"success"`
- `"error_during_execution"`
- `"error_max_turns"`
- `"error_max_budget_usd"`
- `"error_max_structured_output_retries"`

Python has no separate class for each variant. One dataclass flattens all of them into a single shape, and any field that doesn't apply to the returned subtype holds `None`.